**The `plugin@marketplace` format**

`plugin@marketplace` is how an admin of Claude Desktop on third-party (3P) writes each organization design system, a plugin holding brand files for designs and slides. Both names come from the marketplace's `marketplace.json`: the plugin's name goes before the `@` and the marketplace's name after it. A plugin `acme-design-system` in a marketplace `acme-brands` is listed as `acme-design-system@acme-brands`. Order counts, because the first design system in the list is the organization's default.